Someone who holds the Global Administrator or Cloud Application Administrator role in Entra is required before an organization can give Claude Desktop on 3P access to Outlook, OneDrive, SharePoint, and Teams through Anthropic's hosted server. The work begins with consenting to Anthropic's connector app, followed by registering a desktop client app in the same tenant. The tenant and client IDs then go to Anthropic for its allowlist, and Claude Desktop is configured last. These four steps together set up the remote Microsoft 365 connector.